**Structure of the suggested coding prompt for the advisor tool**

Anthropic's suggested executor system prompt for coding with the advisor tool (beta, `advisor_20260301`, Claude Messages API) consists of two blocks in a fixed order:

1. Timing guidance, which says when the executor model calls the stronger advisor model.
2. Advice-handling guidance, placed directly after it, which says how the executor treats the reply.

Both are prepended to the executor's system prompt, ahead of every other sentence that mentions the advisor. The intended result is consistent timing and around two to three advisor calls on each task.